**Which blocks should a keyword filter read to cover documents?**

*Terse version: one block type, or several?*

Three: `attachment`, `text`, and `tool_result`. Inference hooks, available only to Claude Enterprise organizations, can deliver document text in any of them, so an AI security server that reads one type can miss a document. The field differs by type. `text` and `attachment` blocks use `text` (which can be `null` on an attachment), while `tool_result` uses `content`. In Python:

```python
def block_text(block):
    if block["type"] in ("text", "attachment"):
        return block.get("text") or ""
    if block["type"] == "tool_result":
        return block["content"]
    return ""
```